# What `media_type: 9` means in a Zoom RTMS handshake

The number 9 requests audio and transcript together, since AUDIO is 1 and TRANSCRIPT is 8. In the SDK-free RTMS example of the Zoom plugin (anthropics/knowledge-work-plugins), this value travels alongside `protocol_version: 1`, `rtms_stream_id`, a randomly generated `sequence`, a `signature` and `meeting_uuid`, a field that also holds a Video SDK `session_id`. Together these form the signaling handshake request, named SIGNALING_HAND_SHAKE_REQ and identified by `msg_type: 1`.

```javascript
media_type: 9                   // AUDIO(1) | TRANSCRIPT(8)
```